`speed: "fast"` opts in to fast mode, Claude Platform's premium-priced higher output rate, but its location varies by product. In the Messages API, the setting belongs on the request itself. In Managed Agents, it belongs on the agent's model object. Microsoft Foundry is the exception for Messages requests: fast mode there comes from a deployment of a `-fast` model ID, with `speed` omitted.